A developer whose application calls an older Claude model through the Claude API may decide to upgrade it to a current model, such as Claude Opus 5.6 or Claude Haiku 5.5. Anthropic publishes documentation written for that move from a previous version to the latest one. Those documents are called migration guides, and they are part of the Claude Platform documentation.